Every time the cloud bill spikes, Tomasz, a platform engineer, exports tables from the data warehouse, takes screenshots of monitoring dashboards, and pastes it all into a chat. He would like the assistant to look at those systems itself, but he also wants to decide what it can reach.

Connectors in Claude Cowork handle this. A connector links Claude directly to one of your tools, and you add one for each tool you want Claude to use. For the cloud cost anomaly workflow, which finds and explains jumps in a cloud bill, the connectors are:

- **Snowflake**, for the cost-and-usage tables
- **Datadog**, for matching a spike to traffic, a deploy, or a job
- **GitHub**, which is optional, for checking what merged around the date spend changed

Tomasz stays in charge throughout, because the user controls the permissions and access.